**Can Claude run Fulfil's standard reports, even the long ones?**

Yes. Through the Fulfil connector in the Claude marketplace, Claude can run any report built into Fulfil, the ERP for growing e-commerce brands, and it can page through long results. Fulfil's listing illustrates this with a month-end request: "Run the inventory valuation report as of month end and summarize the biggest movers." That single prompt asks Claude to produce the report and then pick out the largest changes in it. The connector's tool list includes `list_reports`, `get_report_schema`, `execute_report` and `get_report_page`.